**Questions and answers: pictures, documents and search results in one Claude Messages API request**

*What is a `search_result` block?* It is a content block that carries your own text to Claude with a `source` and a `title`, so that answers can be attributed to your documents. The feature is stable and available on every model through the Messages API.

*My retrieved article includes a diagram. Can the diagram go inside the result?* No. The `content` array of a search result accepts text only, and images and other media are unsupported there.

*Does that mean Claude can't see the diagram at all?* It can, if you send it as a separate block. A user message lets `search_result` blocks share space with any other kind of content block, so an image block, a document block and a `text` question can all travel next to the results. This freedom applies to the top level of the user message. A `tool_result` that holds a search result can hold nothing except search results.

*When is placing results straight into the user message the right choice?* Choose it when your application has already fetched the results, when you want several results processed at once, or when you are checking citation behavior against content you know. Managed Agents doesn't offer this placement, because it accepts search results only in tool results.

*Could I write the results into an assistant turn, as if Claude had retrieved them itself?* No. An assistant message that contains search results is rejected. The blocks belong in user messages, and a tool result counts because it is sent inside a user message.